**Reading an agent log, line by line**

The log below comes from an imagined session of the example Python async tool loop (based on the docs tutorial "Build an async tool loop") on the Claude Messages API with `claude-opus-5-6`. An async call gets a running result first (`status: "running"`) and a late result afterward. `run_tests` is slow, `read_file` stands for a quick tool, and `wait` is the wait tool.

```text
00:00  response: run_tests          -> start job 3, send running result
00:05  response: read_file          -> send final result
00:09  response: wait, read_file    -> answer both now
00:14  response: run_tests          -> start job 4, send running result
00:20  response: wait               -> hold
03:55  job 3 done                   -> send wait answer + job 3 result
04:12  job 4 done
04:13  response: read_file          -> send final result + job 4 result
```

At 00:00 the loop starts the tests and replies with a running result straight away. Five seconds later, the quick tool receives its final result even though job 3 is unfinished.

The 00:09 line shows `wait` arriving with company. A hold there would keep Claude from the first result of `read_file`, so both calls are answered without delay. At 00:20, `wait` is alone and jobs are running, which is the only case that the loop holds. The hold ends when a running call finishes or the time limit passes. Had nothing been running, the loop would have answered immediately.

At 04:13, job 4's result is already available, so it rides in the message that answers `read_file`.

Claude could also have ended its turn at 00:20 without calling `wait`. The loop treats that as the other way of waiting and continues while a call is running.